The ML-DSA-65 signature on Access Transparency log checkpoints (beta, Compliance API) is one that a custom verifier should require, in addition to the ECDSA signature, if it supports that algorithm. The rule has a dated exception. Before February 12, 2027, the verifier should still accept a checkpoint that lacks this signature. That date falls one week after February 5, 2027, when the ML-DSA-65 key starts signing.